**sec-default and held child processes**

Claude Code's built-in sec-default mod hears a held child (`$.process.open`) as `process.spawn` at its open and at each send. A send is judged alone and also joined to what the child was sent before: the newest 65,536 characters, less any refused send. The config folder's variable in one send and a settings file's name in another are thus refused as one text would be. Every send from the `user` tier (a person's plugins) is refused until the child is closed once a third send in that span was cut short, failed or raised beside another, or where the open was not heard or has ended.